**Thinking on Bedrock, Google Cloud and Foundry: status and ZDR**

*I had it in my head that thinking is a beta you only get through Anthropic's own API. Can I use it on Microsoft Foundry, and is it ZDR eligible?*

Claude's thinking feature is stable, not beta, and Microsoft Foundry supports it. It's stable on each of these platforms:

- Claude API
- Amazon Bedrock, including bedrock-runtime
- Claude Platform on AWS
- Claude Models on Google Cloud, in both the Anthropic managed and Google managed forms
- Microsoft Foundry

Thinking is also eligible for zero data retention (ZDR). That eligibility has a qualification: restrictions apply to Covered Models, so check whether the model you plan to call is one of them.